A podcast research tool warns users when their selected transcripts are too long for one request. Its check dates from an older Claude model and assumes 750,000 words per million tokens, so it approves a 700,000-word selection for Claude Mythos 5.2.

That ratio is out of date. The tokenizer, which splits text into the tokens that a context window is measured in, changed with Claude Opus 4.7. On this current tokenizer, 1M tokens is roughly 555k words or 2.5M Unicode characters. The figure of about 750k words per 1M tokens applies to models before Claude Opus 4.7. A 700,000-word selection is therefore well beyond the 1M-token window of Claude Mythos 5.2 (verified organizations only). The check should use roughly 555k words, or roughly 2.5M characters if counting characters is easier. Both numbers are approximate, so the tool should leave a margin.